**Q: Quick check: a Pydantic v2 validator needs `@classmethod` as well as `@field_validator`, yes?**

Yes. The Python MCP server guide in Anthropic's mcp-builder skill states that Pydantic v2 validators require the `@classmethod` decorator, and it adds that type hints are required for validator methods. Its example, from a model named `CreateUserInput`, stacks `@field_validator('email')` above `@classmethod`:

```python
@field_validator('email')
@classmethod
def validate_email(cls, v: str) -> str:
    if not v.strip():
        raise ValueError("Email cannot be empty")
    return v.lower()
```

The type hints are `v: str` and `-> str`. When the value is empty after stripping, the method raises `ValueError`. Otherwise it returns `v.lower()`, the lowercase form of the address.